An operations lead at a game publisher wants her LLM gateway to record which developer and which coding session produced each request. She isn't sure whether the identifying details she reads must also be passed on to the model provider.

They can stop at the gateway. Claude Code adds request headers that begin with `x-claude-code-`, such as `x-claude-code-session-id`, and it sends the developer's gateway credential. A gateway can use both for routing, attribution, and tracing without forwarding them upstream. Her gateway can read the credential to identify the developer, log the session ID, choose a route, and leave those values out of the upstream call.

Other headers follow a different rule: `anthropic-version` and `anthropic-beta` should go upstream unchanged. So should `Authorization` when the gateway authenticates to Anthropic with the developer's claude.ai login rather than a key of its own.